**Our telemetry dashboards filter on `service.name = claude-code`. Will sessions from the desktop app's Code tab still match after we upgrade to Claude Code 2.1.332?**

By default they won't. Claude Code 2.1.332 changed the default OpenTelemetry `service.name` for desktop Code tab sessions to `claude-code-desktop`, so a filter keyed on `claude-code` needs attention. The changelog gives two ways to handle it. You can update those filters to account for the new name, or you can set the `OTEL_SERVICE_NAME` environment variable to keep the old one:

```bash
OTEL_SERVICE_NAME=claude-code
```

This change is specific to sessions in the desktop Code tab and concerns only the default value of the service name.